Rubric criteria in a Claude Managed Agents outcome (the kickoff for one checkable deliverable) are what the harness uses to grade the agent's work and to iterate on it. Each criterion should be explicit and gradeable independently of the others. "A CSV with a numeric `price` column per SKU" meets that bar, while "a good report" fails it. Having no rubric yet is no reason to skip the outcome: a starter version can be drafted from the job description, marked as a starter, and tuned later.